**Reviewing a pull request that only edits the model name to Claude Opus 5.6. Every test passed on the old model. Safe to approve?**

Not on that evidence. Passing on your current model doesn't show that Claude Opus 5.6 accepts the same Messages API request, and an ID-only change can turn working calls into 400 errors. Check the request against the Opus 5.6 rules. It should omit `thinking` or set its type to `"adaptive"`, use a `tool_choice` type of `auto` or `none`, and leave out `temperature`, `top_p` and `top_k`. The `messages` list must not end with a prefilled assistant turn, and the model's data retention requirement must be met. Ask the author to rerun the tests against `claude-opus-5-6` itself.